# Troubleshooting: Common Surprises for New Claude Code Users

**"I keep pasting code into the conversation, as I did in Claude.ai."**
That habit is unnecessary in Claude Code, Anthropic's agentic coding tool. Unlike Claude.ai, it can reach your files, your terminal and your whole codebase directly. Describe what you want, and Claude Code does the work in the project itself, with no copying back and forth.

**"It answered my question without loading every file."**
This is expected. Claude Code works within a context window, which serves as Claude's working memory. The window holds a great deal, yet it cannot hold everything at once. For that reason Claude Code looks for strategic routes to an answer inside the codebase and avoids pulling the entire project into context.

**"I don't understand this part of the project well enough to point it at the right place."**
Ask Claude Code about it. Because it can read and understand a codebase, it can explain how a feature works or trace a bug throughout your code. A request such as "Explain how the login feature works" is a reasonable place to start.

**"It stops to ask me before running commands or changing files."**
Claude Code is following its permission mode, which determines how closely you supervise it. Asking first is the hands-on option. For a more hands-off session, use auto mode, where a background safety check screens most actions in place of those questions.

**"It ran a command without asking me."**
Check whether auto mode is in use, since it relies on the background check for most actions. If you prefer to approve commands and changes yourself, choose a permission mode in which Claude Code asks you first.